# Worked example: resolving `~~Jira` in a plugin

Suppose Claude is following the cowork-plugin-customizer skill, from the cowork-plugin-management plugin in Anthropic's knowledge-work-plugins repository, and is customizing a plugin that contains the value `~~Jira`. The `~~` prefix marks a customization point, and finding such values is the first step of the skill's workflow for MCP servers (connectors).

Next, the skill has Claude check whether earlier phases already showed which tool the user uses. If so, Claude is to search for that one tool, take its `url`, and skip ahead to the connect step.

In this example nothing is known yet, so the instruction is to call `search_mcp_registry`, which searches the MCP directory, with the keywords mapped to the category. The keyword `jira` belongs to `project-management`:

```json
{ "keywords": ["asana", "jira", "linear", "monday", "tasks"] }
```

Other categories have their own lists. `software-coding` maps to `github`, `gitlab`, `bitbucket` and `code`; `chat` to `slack`, `teams` and `discord`; and `documents` to `google docs`, `notion` and `confluence`.

Claude is then told to show all the results and ask the user which one they use. If the chosen MCP isn't connected, the skill calls for `suggest_connectors`, whose input has this shape:

```json
{ "directoryUuids": ["uuid1", "uuid2"] }
```

That tool renders a Connect button for each listed MCP, letting the user install or connect it. The final step is to update the plugin's MCP config with the `url` that `search_mcp_registry` returned for the chosen server.